Two shutdown timers need to agree when Anthropic's MCP Gateway, the component that routes tunnel requests to internal MCP servers, runs under Docker Compose. The gateway config's `shutdown_timeout: 30s` sets how long it waits for in-flight requests, and the Compose setting that should match it is `stop_grace_period: 30s` on the `mcp-gateway` service. That same Compose file sets `user: "65532:65532"` for non-root execution, `read_only: true`, `no-new-privileges:true` and `cap_drop: ALL`, and references every image by SHA256 digest. Together these settings are the security measures of the reference Compose deployment for MCP Tunnels, which is in private beta.